A developer adding instructions to an assistant for a landscaping firm worries that every reply will end with a list of things to reconsider, and that staff will tire of it. The discernment-nudge skill in Anthropic's anthropics/skills repository addresses that worry directly: "Silence is the right default." The nudge is a set of 2-3 short follow-up questions after an answer, and the skill tells Claude to add it only when two conditions both hold. There must be something concrete worth reflecting on, and the user must not have already signaled that verification is covered. Claude is to leave it off when it would be noise. The skill ranks one outcome as worse than noise, which is overriding something the user already said.